The system prompt for a veterinary clinic's appointment-reminder agent lives in a shared note that three people edit, and nobody can say what changed last week. Claude Managed Agents treats agents and environments (the sandbox configurations where tools run) as version-controlled definitions, written as files and synced with the `ant` CLI's `ant apply`.

The agent goes in `agents/reminders.md`. Its YAML frontmatter carries `name`, `model`, `tools`, `mcp_servers` and `skills`, and the Markdown body below it is the system prompt. A new environment goes in a YAML file such as `environments/clinic.yaml`.

If the clinic already has an environment that it wants to share, the developer writes no environment file, since that file would create a second environment. The existing `env_...` ID is used wherever an environment is named, including runtime code and a deployment file's `environment_id`.